**Telling the Google Cloud offerings apart by their first task**

Two colleagues are each getting Claude running through a Google Cloud project. One was told to install an SDK and then make a first request. The other was told to set up an account and then make a first request. The colleague who starts at the SDK install is following the path of Claude Models on Google Cloud (Google managed), which Google runs within Agent Platform. Account setup as the opening task marks Claude Models on Google Cloud (Anthropic managed), the offering that has a new Anthropic organization for the project.